**Publish (Connectors Directory developer portal)**

**Publish** is the control that lists an approved connector in Claude's Connectors Directory. A connector is a remote MCP server or an MCP App, and after Anthropic approves its submission, the author selects **Publish** on that connector's page in the developer portal at claude.ai/directory/manage. One exception applies: a listing that uses an option under **Users connect to different URLs** can be published only once it has the **Verified** label. An author who can't see the control asks an organization Owner, or anyone with the **Directory** permission, to publish.